The Prisma plugin for Claude Code has several key capabilities for working with Prisma Postgres. It creates and configures databases, executes queries and analyzes their results, and manages schema migrations. It also handles backups and connection strings. For looking through stored records, the plugin can open Prisma Studio, where a user browses the data.